A narrow request such as "PTO for part-time employees in California" is said to get a better answer than the bare phrase "PTO policy." Likewise, a natural question like "Can I work from Europe for a month?" is preferred over the keyword string "international remote work policy." Both pieces of advice, being specific and asking in plain language, come from the tips for the `/policy-lookup` command in Anthropic's human-resources plugin.